**Activity Feed retention in the Compliance API**

The Activity Feed, part of Anthropic's Compliance API, retains data for 6 years. That period comes from the Compliance API's own retention model, which governs data accessible through it. The model sits outside both the legacy zero data retention (Legacy ZDR) arrangement and the HIPAA readiness arrangement, so it has to be understood separately from those two.